**Q: We're a small team with no paid regulatory subscription. A colleague says Reg Monitor can run on free sources alone. True?**

Your colleague is right. In Reg Monitor, the regulatory-feed template in Anthropic's claude-for-legal repository, the `feed-reader` worker targets the Federal Register by default. That is a free public API and needs no MCP. The template's README says the Federal Register API alone is workable for teams that have only free sources. If the team later subscribes to a paid regulatory feed or uses direct agency RSS, two changes are needed: add those endpoints to the feed-reader's web_fetch allowlist, and adjust the orchestrator's scan plan.